The Binder Gauntlet guide, in Anthropic's `anthropics/life-sciences` repository, states the data terms of the grant-based program in which its binder design sessions run. Processing takes place on Anthropic's first-party service, under the program's published terms. Anthropic retains program usage for 30 days on every program surface. Zero data retention is not available, and existing zero-retention or custom-retention agreements do not apply to usage under a grant. The guide also says Anthropic never uses program usage for model training or product improvement.